**Which models are turned on for an organization?**

The Compliance API reports, model by model, whether an organization has it on and how high its effort level may go. The model is named in `api_name`, the on or off state is `enabled`, and the organization-wide cap is `max_effort_level`, which is null without a cap and otherwise `low`, `medium`, `high`, `xhigh` or `max`. These entries form the `model_access` setting returned by GET `/v1/compliance/organizations/{organization_id}/settings`. Coverage extends to models that are publicly available without separate approval, and the values are organization-wide rather than a member's final access.